**Editor's markup of a team wiki entry on the Security posture page in claude.ai**

A teammate drafted five lines about the page for an internal wiki. Each needed a correction.

> *Draft:* "Open Organization settings and click Security Center."

The menu item under **Organization settings** is **Security posture**. **Security Center** is the heading you see once the page loads. Add the direct link: https://claude.ai/admin-settings/security-center.

> *Draft:* "To hide the page for a while, turn it off. Nothing else changes."

Name the control: **Turn off Security Center**, in the actions menu at the end of the page's header row. Then delete the second sentence. Everyone who can see the page gets **Security Center is off** and no results, and the Compliance API's Security posture endpoint returns 404 for the organization for as long as the page stays off.

> *Draft:* "Only an Owner can turn it back on."

This repeats the notice shown to members whose only access comes from the **Security posture** row of a custom role, who get no **Turn on** button. The actual group is wider: an Owner, a Primary owner, or a member whose custom role has **Owner access** each sees the button.

> *Draft:* "Compliance API calls fail unless you have a role on the page."

Remove this line. When the Compliance API answers a call, no member's access to the page is checked.

> *Draft:* "If a save is refused, ask an Owner to save it for you."

The page can refuse an attestation because of its comment, and role plays no part in that refusal. An Owner is subject to it as well.